**If I disconnect Gmail, Claude Duet forgets everything it learned from my email, right?**

Not quite. Disconnecting an app stops Claude Duet from accessing it from that point on, but memory of past information from earlier conversations is kept. After you disconnect Gmail, Claude Duet can no longer get into it, yet details that came up in earlier conversations stay in memory. You start every app connection yourself, you can disconnect any app at any time, and access is managed in your Claude settings. Claude Duet is a research preview offered through a waitlist on Pro, Max, and Ultra plans in the US, India, Indonesia, Brazil, and Japan.